`SKILL.md` is only one of the files an enterprise reviewer reads when vetting an Agent Skill. The review extends to all referenced markdown files and to any scripts or resources bundled in the Skill directory. Scripts (`*.py`, `*.sh`, `*.js`) are rated High concern, since they run with full environment access. Beyond reading them, the reviewer runs them in a sandboxed environment and confirms that their outputs align with the Skill's description.